When a company sends its customers' requests to Claude models that require data retention, it may want eligible customers to have no retention. That is the situation for offering zero data retention (ZDR) to end customers, the term for a company's own customers. Setup comes first and the offer follows. Anthropic may name a later deadline for one particular model, and in that case the company finishes that model's setup by the deadline. The later date doesn't necessarily postpone everything, because acceptance of the ZDR terms might be needed earlier.